**Shouldn't my MCP App widget answer other copies on the BroadcastChannel as soon as it loads?**

No. In the supersession election, which keeps only the newest copy of a widget active in a Claude conversation, a widget should ignore inbound messages until its own key is finalized. The key arrives from your server through the `toolresult` event, and replying earlier would send siblings an undefined key. The handler also drops empty messages and any message bearing the widget's own `instanceId`:

```ts
const channel = new BroadcastChannel("my-app-cart-supersede");

channel.onmessage = (ev) => {
  const msg = ev.data;
  if (!msg || msg.instanceId === instanceId) return;
  if (!keyFinalized) return;
  // reply to siblings and compare keys here
};
```

`keyFinalized` is a boolean in your TypeScript widget code that starts as `false`. The `toolresult` listener sets it to `true` once it has read a valid `createdAt`.